**I updated an agent on Bedrock, sending just the part of the tools I wanted to change. I assumed it merged like a patch. Now a tool I'd switched off seems to be back. What happened?**

Updates don't merge that field. In Claude Managed Agents on Amazon Bedrock (beta), updating an agent replaces its `tools` (`Tools` in C# and Go) with whatever you send. A toolset's `configs` list holds per-tool entries, and one of those entries was probably what disabled your tool. Omit such an entry from an update and the tool can become enabled.

To avoid this, read the agent first, edit the `tools` you get back, and send everything you want to keep, including each entry that disables a tool.